A restaurant group's Go service tells its menu-writing agent which folder holds saved notes, building the path by pasting in the collection's name, "Spring & Summer Menus". The agent finds nothing there.

In Claude Managed Agents, each attached memory store (beta; text documents that persist across sessions) is mounted in the sandbox as a directory under `/mnt/memory/`. The directory name is a filesystem-safe slug of the display name: lowercased, with every run of non-alphanumeric characters collapsed into one hyphen. "Demo Memory" therefore mounts at `/mnt/memory/demo-memory/`.

Reimplementing that rule is the wrong fix. The session's memory-store resource returns the exact path in `mount_path`, and code should read it from there. The field is `MountPath` in Go and C#, and `mountPath` in Java and PHP. Amazon Bedrock is the exception to all of this: there the agent reaches a store through memory tools the service runs, not a mounted directory.